An operations analyst at a publishing house keeps a hand-typed spreadsheet of every manuscript file stored with the Claude API: name, format, size and dates. The typing is slow, and she wonders whether a script could fill in the columns.

Get File Metadata, the Claude API's beta files endpoint `GET /v1/files/{file_id}`, reports these details for a given file ID. A sample 200 response has nine fields:

```json
{
  "id": "file_011CNha8iCJcU1wXNR6q4V8w",
  "created_at": "2025-04-15T18:37:24.100435Z",
  "filename": "document.pdf",
  "mime_type": "application/pdf",
  "size_bytes": 102400,
  "type": "file",
  "downloadable": false,
  "expires_at": "2025-05-15T18:37:24.100435Z",
  "scope": {
    "id": "id",
    "type": "session"
  }
}
```

Her name column maps to `filename`, format to `mime_type`, size to `size_bytes`, and the two date columns to `created_at` and `expires_at`. The response also supplies `id`, `type`, `downloadable` and `scope`, which she can add as new columns.